**Can someone give me the short version of what EFS does and doesn't do on Google Cloud's Agent Platform? I have to brief my manager.**

Enterprise Frontier Safeguards (EFS) is a beta feature. On Agent Platform, it keeps encrypted copies of the prompts and responses that it covers, and those copies sit in Cloud Storage buckets within your own Google Cloud project.

Three limits belong in the briefing:

- Coverage extends only to the endpoints and models listed in the setup guide that your Anthropic account team gives you.
- Batch prediction is not covered.
- Traffic that includes protected health information (PHI) must not use EFS, even when you have a Business Associate Agreement (BAA) with your cloud provider.